# How to open and maintain an MCP webhook subscription

These steps follow the MCP Events extension as accepted in SEP-3415 (created 2026-10-05, status Final).

**1. Prepare a signing secret.** `delivery.secret` is required and comes from the client; the server never creates one. It must be a Standard Webhooks symmetric secret: `whsec_` followed by the base64 encoding of 24 to 64 random bytes. Servers must reject anything else with `InvalidParams`.

**2. Call `events/subscribe`.**

```json
{
  "jsonrpc": "2.0",
  "method": "events/subscribe",
  "id": 2,
  "params": {
    "name": "incident.created",
    "arguments": { "severity": "P1" },
    "delivery": {
      "mode": "webhook",
      "url": "https://proxy.example.com/hooks/client123",
      "secret": "whsec_<base64-of-24-to-64-random-bytes>"
    },
    "cursor": null,
    "maxAgeMs": 300000,
    "ttlMs": 3600000
  }
}
```

`ttlMs` only suggests a lifetime. Omit it for the server default, or send `null` to ask for no expiry.

**3. Read the response.**

```json
{
  "resultType": "complete",
  "id": "sub_a3f1c8e2b0d49f7e",
  "refreshBefore": "2026-02-19T16:30:00Z",
  "cursor": "cursor_start_001",
  "truncated": false
}
```

`id` is derived by the server, `cursor` is a watermark that is safe to persist, and `truncated` is true when delivery began later than the cursor you supplied. `refreshBefore` is always present and is the grant that counts: an ISO 8601 expiry time, or `null` for no expiry. It should not exceed your suggestion, although a server may raise an impractically short one to its minimum.

**4. Accept deliveries.** The server POSTs `{eventId, name, timestamp, data, cursor}` with a Standard Webhooks signature, and the endpoint answers 200 OK.

**5. Refresh.** Unless the grant was `null`, you must call `events/subscribe` again with the same subscription key before `refreshBefore`. Each refresh brings a new grant.

**6. Finish.** Send `events/unsubscribe` with `{name, arguments, delivery: {url}}`, or stop refreshing and let the lifetime run out.